The Java backend of a public library's catalog will write short book blurbs using Claude Opus 4.6. Its developer wants the calls to go through the library's AWS account and US regions, and she needs to know how to aim the client at Amazon Bedrock.

With Anthropic's Java SDK, she hands the client builder a backend. `BedrockBackend.fromEnv()`, from `com.anthropic.bedrock.backends.BedrockBackend`, uses the default AWS credential provider chain.

```java
import com.anthropic.bedrock.backends.BedrockBackend;
import com.anthropic.client.AnthropicClient;
import com.anthropic.client.okhttp.AnthropicOkHttpClient;
import com.anthropic.models.messages.MessageCreateParams;

void main() {
    AnthropicClient client = AnthropicOkHttpClient.builder()
        .backend(BedrockBackend.fromEnv())
        .build();

    var message = client
        .messages()
        .create(
            MessageCreateParams.builder()
                .model("us.anthropic.claude-opus-4-6-v1")
                .maxTokens(256)
                .addUserMessage("Hello, world")
                .build()
        );
}
```

The value given to `.model(...)` begins with `us.`, which selects the US regional endpoint (CRIS) on `bedrock-runtime`. It must be called from a covered region such as `us-west-2`. The latest SDK defaults to API version `2026-10-21`, unsupported on Bedrock by models numbered 4.6 or lower, so she stays on an earlier SDK version.